# How to read one review notice with curl (Claude API, beta)

This procedure fetches a single compliance review notice, a message from Anthropic to your organization, through the beta Get Review Notice endpoint of the Claude API.

**1. Choose the key.** An Admin API key that has the `read:compliance_review_cases` scope can call this endpoint. Put that key in the environment variable `ANTHROPIC_API_KEY`.

**2. Set the notice ID.** The endpoint has exactly one path parameter, `notice_id`. It is a string, and notice IDs have the form `rvn_...`. Store the ID in `NOTICE_ID`.

**3. Send the request.**

```bash
curl https://api.anthropic.com/v1/compliance/review/notices/$NOTICE_ID \
    -H 'anthropic-version: 2026-10-21' \
    -H "Authorization: Bearer $ANTHROPIC_API_KEY"
```

The shell expands `$NOTICE_ID` into the last segment of the path `/v1/compliance/review/notices/{notice_id}`. The key travels in the `Authorization` header as a bearer token. The `Authorization` line uses double quotes so that the shell substitutes the variable, while the version line can stay in single quotes because it holds a literal value.

**4. Know which headers are optional.** Get Review Notice accepts two optional headers. `anthropic-version` is a string, and the command above sets it to `2026-10-21`. `anthropic-beta` is an array of AnthropicBeta values, and the command above leaves it out.

The request uses the GET method and identifies the notice entirely through the ID in its path.